A small business owner who needs to decide which products to promote over the next 30 days, which offers to run and which items to hold can get those priorities as a ranked brief built from sales data. The brief rests on finding top sellers and slow movers and then accounting for seasonality. It stops at strategy, so it contains neither a posting calendar nor creative assets. The skill that produces it is content-strategy, found in Anthropic's Small Business plugin in the anthropics/knowledge-work-plugins repository on GitHub.